`analytics-usage-cost-2026-08-24` is the header that a request must carry in order to fetch token usage and cost data from Anthropic's beta analytics endpoints for Claude Console and Claude Enterprise organizations. The date inside the header, 2026-08-24, differs from the date of the beta announcement, October 29, 2026. The API that requires this header is the Usage and Cost Analytics API.